After months of use, Elena's documentation subagent in Claude Code seems unaware of notes near the bottom of its memory file. She opens the file, finds it several hundred lines long, and wonders whether she was supposed to be maintaining it.

The file is `.claude/agent-memory/<agent-name>/MEMORY.md`, which subagents with `memory: project` in their frontmatter use while auto memory (Claude's saved notes across sessions) is on. It is an index of the notes the subagent has saved, in the same format as the main auto memory index, and the subagent creates and updates it itself.

The symptom comes from a loading limit. Only the first 200 lines, capped at 25KB, are loaded into the subagent's system prompt when the subagent runs. Entries past line 200, or beyond 25KB, are not part of what gets loaded there.